A freelancer building an event-planning assistant in Python has been pasting the same block of "call Claude, run tool, call again" code three times in a row. He wants one function that works for any number of tool requests.

Claude Academy's "Building with the Claude API" course gives this loop pattern for multi-turn tool use, where Claude requests several tools before answering:

```python
def run_conversation(messages):
    while True:
        response = chat(messages)

        add_assistant_message(messages, response)

        # Pseudo code
        if response isn't asking for a tool:
            break

        tool_result_blocks = run_tools(response)
        add_user_message(messages, tool_result_blocks)

    return messages
```

Here `chat` calls Claude, `run_tools` executes the requested tools, and the two `add_` helpers append to the history. The break check is pseudo code, so it won't run as written; he must replace it with a real test. Once Claude stops asking for tools, the function returns the full message list.